**When a Claude model refuses to stop thinking**

Some Claude models keep thinking on at all times, and an attempt to switch it off ends in HTTP 400. The Claude API's `invalid_request_error` then says `"thinking.type.disabled" is not supported for this model. Use "thinking.type.adaptive" and to minimize thinking, set "output_config.effort" to "low".` The value that triggers this is `thinking: {"type": "disabled"}`. A working request simply has no `thinking` field (`Thinking` for C# and Go SDK users), which results in adaptive thinking.